Creating a shared line group in Zoom Phone takes a POST to `/phone/shared_line_groups` (`createASharedLineGroup`), and a GET there lists groups (`listSharedLineGroups`). Reading one group uses `GET /phone/shared_line_groups/{sharedLineGroupId}` (`getASharedLineGroup`). Updating and deleting use `/phone/shared_line_groups/{slgId}`, with PATCH for `updateASharedLineGroup` and DELETE for `deleteASharedLineGroup`. The placeholder changes from `sharedLineGroupId` to `slgId` between these operations in the Shared Line Group table of the partner-built Zoom plugin's Phone reference in anthropics/knowledge-work-plugins.